**Catching projects that a time window misses**

Some projects become part of the Compliance API's project list while carrying timestamps older than the window a client is watching. A filter on recent creation or update times would pass over them. Seeing them requires a request that omits the time filters, as below, to the List projects endpoint, `GET /v1/compliance/apps/projects`.

```bash
curl https://api.anthropic.com/v1/compliance/apps/projects \
    -H 'anthropic-version: 2026-10-21' \
    -H "Authorization: Bearer $ANTHROPIC_COMPLIANCE_API_KEY"
```